What separates an ongoing content operation from a one-off campaign is a calendar that persists from one session to the next, according to Anthropic's Small Business plugin. For that reason Claude is directed to add to the schedule that already exists and not to rebuild it each time the owner returns. This persistent schedule is called the standing calendar, and it is the foundation of the plugin's social-content-engine skill in the anthropics/knowledge-work-plugins repository on GitHub.